**Q: Does confirming custodian accounts add a separate round of questions in Claude for Financial Advisors?**

It isn't meant to. The plugin's rules for account-only systems, which are systems like custodians that record accounts and owners but have no household object, treat "which accounts belong to this household?" as the household question the skill already asks. They also set the timing: when another question is open, Claude is told to ask this one in the same message. So if a skill has something else to ask the advisor at that point, the question of which accounts belong should arrive together with it. The advisor's answer determines which accounts the system read covers.